`{"type": "disabled"}` sent as the `thinking` value to Claude Sonnet 5.5 produces a 400 `invalid_request_error` on the Claude API, with this text:

```text
To turn thinking off on this model, send "thinking": {"type": "between_tools"} instead of {"type": "disabled"}. The model does not think before responding. The short updates it writes between tool calls come back as thinking blocks.
```

Resend the request with `{"type": "between_tools"}` and effort at `high` or lower. The message also tells you what to expect afterward: no thinking ahead of the response, and short updates returned as `thinking` blocks.